**Which thinking mode to choose on recent Claude models**

A developer who wants extended thinking from a recent Claude model has one recommended setting to remember. If the target is Sonnet 4.6 or newer, Opus 4.6 or newer, or a Fable or Mythos model at version 5, 5.1 or 5.2, the Messages API request should use the adaptive mode. That mode is called adaptive thinking, and it is written in the request body as `"thinking": {"type": "adaptive"}`.